`external_key_id` is the ID of the customer-managed encryption key (CMEK) configuration used for an Anthropic Workspace. When it is set, data stored for the Workspace is encrypted with the referenced key. Setting the field requires CMEK to be enabled for the organization, and the key configurations themselves are created with the External Keys API. The `anthropic_workspaces` data source in the Anthropic Terraform provider returns it as a read-only String on each entry of `items`.